**Need to rename one plugin and delete another from my Claude Code marketplace. How do I avoid "not found" errors for existing users?**

Add a `renames` map at the top level of `marketplace.json`. Without it, Claude Code reports `Plugin "<name>" not found in marketplace`; with it, existing users are migrated. Each key is a former name, and its value is the current name, or `null` for a plugin you removed from `plugins`:

```json
{
  "name": "your-marketplace",
  "owner": { "name": "Your Org" },
  "plugins": [
    { "name": "code-formatter", "source": "./plugins/code-formatter" }
  ],
  "renames": {
    "formatter": "code-formatter",
    "legacy-linter": null
  }
}
```

Here `formatter` became `code-formatter`, and `legacy-linter` is gone.